**I'm starting a new Zoom integration with Claude's Zoom plugin and I know I'll need webhooks. So `setup-zoom-webhooks` is the first skill to reach for, right?**

Not by its own account. The `setup-zoom-webhooks` skill, part of the partner-built Zoom plugin in anthropics/knowledge-work-plugins, calls itself "Background reference for Zoom event delivery over HTTP." Its instruction to Claude is: "Prefer workflow skills first, then use this file for verification, subscription, and delivery details."

Workflow skills are the plugin's slash workflows, such as `/start`, which takes a Zoom app idea and routes it to the right product and build path. Once a workflow has set the direction, the webhook skill supplies the specifics of verifying requests, subscribing to events and handling delivery.